A teammate wiped last month's sessions for a gym membership app's support agent, and now the developer wants to revisit why that agent was once flagged. She had considered copying every finding into a separate archive in case this happened.

Deleting the session didn't remove the review. With risk detection in self-hosted Claude Managed Agents, where Claude reviews agent sessions daily and reports risky behavior, reviews stay in your database, and they remain after you delete a session. The review of the flagged session is therefore still stored. The same behavior matters for cleanup: anyone who deletes sessions expecting all related records to vanish should know that the reviews persist. The risk detection data handling details describe this further.